An office manager at an architecture studio needs a cost workbook, a client presentation, a printable summary and a written proposal. She asks the studio's developer whether each format means building something from scratch.

It doesn't, because the Claude Skills Cookbook lists four pre-built skills that come with Claude, each with its own ID. The Excel skill, `xlsx`, creates and manipulates workbooks with formulas, charts and formatting. PowerPoint, `pptx`, generates professional presentations with slides, charts and transitions. The PDF skill, `pdf`, makes formatted PDF documents containing text, tables and images. Word, `docx`, generates documents with rich formatting and structure. The ID is what goes into `skill_id` when a request enables the skill, as the cookbook's Excel example shows:

```python
container={
    "skills": [
        {"type": "anthropic", "skill_id": "xlsx", "version": "latest"}
    ]
}
```